**Claude Code login limited to certain organizations**

Even a user who already signed in with an account in the right organization can meet the Claude Code login prompt at first launch, because an organization restriction triggers that prompt for members and non-members alike. The way through is an account in one of the required organizations, and anyone lacking one needs the administrator to add them. Administrators create this restriction on claude.ai logins by setting `forceLoginOrgUUID` in managed settings.